**Annotated configuration: one constant per code execution need (Python)**

A small module can hold the tool definitions that an application passes in `tools` to `client.messages.create` with Anthropic's Python SDK. Each entry enables Claude's code execution tool, a sandbox for running commands and editing files.

```python
SHELL_AND_FILES = {"type": "code_execution_20250825", "name": "code_execution"}
PROGRAMMATIC = {"type": "code_execution_20260120", "name": "code_execution"}
NEWEST = {"type": "code_execution_20260521", "name": "code_execution"}
```

`SHELL_AND_FILES` gives Bash commands and file operations. It suits any job that needs nothing more, and its behavior is uniform across supported models.

`PROGRAMMATIC` keeps those abilities and adds two: REPL state persistence, and programmatic tool calling, in which sandbox code invokes the request's other tools. Jobs needing either feature use this version or a later one. So do jobs that pair code execution with `web_search_20260209`, `web_fetch_20260209` or later versions, which require at least `code_execution_20260120`.

`NEWEST` runs on the `code_execution_20260120` runtime with a revised tool description.

One model breaks the pattern. Claude Haiku 4.5 (`claude-haiku-4-5-20251001`) accepts all three constants, yet `PROGRAMMATIC` and `NEWEST` deliver only what `SHELL_AND_FILES` does. Programmatic tool calling isn't available on that model, and REPL state persistence relies on it. An accepted request therefore doesn't prove that those features are active.

The module deliberately omits `code_execution_20250522`, the Python-only type. An integration still using it can follow the documented upgrade to the latest version.

These constants need review whenever the application moves to a new Claude model. Nothing guarantees that an older tool version keeps working with a newer model, so the review covers tool version and API support, and favors the newest version the integration supports.